**When to end the temporary retention of `0`**

Sessions idle beyond your usual limit lose their `/workspace` files once normal retention returns after a self-hosted Claude Managed Agents restore. Let that limit elapse, counted from the restore, and on some older releases wait for your next upgrade as well. Sessions you unpaused need their idle time reset beforehand. After that, write the noted value back to `CMA_SANDBOX_WORKSPACE_KEEP` in `.env` or to `dispatcher.retentionDays` in the sandbox values files. With nothing noted, deleting the `.env` setting brings back the default, and Kubernetes needs no edit because its default is already `0`.